**`otlpEndpoint` and skill scan results in Claude Desktop on 3P**

`otlpEndpoint` is the setting that an administrator of Claude Desktop on third-party (3P) uses to collect the results of skill scanning, the optional check of users' skills and uploaded plugins for signs of malicious content. Once it is set, Claude Desktop sends scan records to the organization's own OpenTelemetry collector. The Enterprise Admin Console doesn't show scan results, so they have to be collected this way. One other setting can stop the records: while `otlpDesktopLogLevel` is `off`, Claude Desktop sends none.